Four questions sort out how to build a custom-tool agent on the Claude Messages API. Must a human approve calls? Is custom logging required? Should tools execute only under certain conditions? Will a slow call be answered immediately with `status: "running"`, the pattern known as async tools? A yes to any of the first three points away from the SDK's automated tool runner (beta), and a yes to the last rules it out because the runner does not support that pattern. In each case, write the manual agentic loop yourself.